An engineer who remembers hitting a feature limit on Vertex AI should not assume the same limit exists wherever Claude is reached through a Google Cloud project. If requests go to `claude.googleapis.com`, the baseline is the Claude API: the same request bodies, streaming, responses and model IDs such as `claude-opus-5-6`, minus the platform-specific exceptions that Anthropic documents. That offering is Claude Models on Google Cloud (Anthropic managed). In TypeScript it is called with the beta client below, never with `AnthropicVertex`.

```typescript
import { AnthropicGoogleCloud } from "@anthropic-ai/google-cloud-sdk";

const client = new AnthropicGoogleCloud();
```